`autoCompactEnabled` and `autoCompactWindow` are Claude Code memory and context settings that control automatic compaction. `autoCompactEnabled` turns automatic compaction off or on. `autoCompactWindow` sets how full the context gets before Claude Code compacts it. Both can go in any settings file: `~/.claude/settings.json`, `.claude/settings.json`, `.claude/settings.local.json`, or managed settings deployed by an organization.